`putAdditionalProperty()` in the Anthropic Java SDK sets an undocumented parameter on a nested header, query parameter or body class of a Claude API request. It is called on the nested object's builder, such as `Metadata.builder()`. Once that nested object is built, its `_additionalProperties()` method gives access to what was added. The snippet isolates the nested call:

```java
import com.anthropic.core.JsonValue;
import com.anthropic.models.messages.MessageCreateParams;
import com.anthropic.models.messages.Metadata;

MessageCreateParams params = MessageCreateParams.builder()
    .metadata(
        Metadata.builder()
            .putAdditionalProperty("secretProperty", JsonValue.from("42"))
            .build()
    )
    .build();
```